**Q: My Java app receives its Claude API key at runtime, so the environment isn't where it comes from. How do I hand that exact key to the client?**

Use the builder and its `apiKey` method:

```java
import com.anthropic.client.AnthropicClient;
import com.anthropic.client.okhttp.AnthropicOkHttpClient;

AnthropicClient client = AnthropicOkHttpClient.builder()
    .apiKey("your-api-key")
    .build();
```

Replace the placeholder with the value that your app holds. The Anthropic Java SDK intends this form only for situations like yours, where one specific key has to be injected. Otherwise, and particularly in local development, call `AnthropicOkHttpClient.fromEnv()`, which picks up `ANTHROPIC_API_KEY`, `ANTHROPIC_AUTH_TOKEN` or an `ant auth login` profile.